**Q: When the S&P Global tear-sheet skill works out margins and growth rates, does Claude do it bit by bit as the data arrives?**

No, it happens in one pass after data collection. The tear-sheet skill belongs to the partner-built S&P Global plugin in Anthropic's anthropics/financial-services GitHub repository, and it produces company tear sheets as Word documents from S&P Capital IQ data. Its Step 3b, "Calculate Derived Metrics," begins only once all data collection is complete and the intermediate files (the data files saved to disk after each query) are written. Claude is told to read all of those files back into context and compute every derived metric in a single dedicated pass. The step is calculation only, so no new MCP queries to the S&P Global tools are made during it.